`claude plugin test [directory]` runs the tests for a mod. In Claude Code, a mod is a plugin whose code registers event handlers. The command works without a Claude Code session, without signing in, and without a network connection. Its one argument is the mod's directory, which defaults to the current directory. To test a mod stored in `./first-mod`, run this in your shell:

```bash
claude plugin test ./first-mod
```